Does baggage leave your application when it calls Claude? It does whenever the OpenTelemetry setup writes baggage, the key-value pairs of the W3C `baggage` header, because the Anthropic SDK then includes it on each request to the Claude API. The same setup governs `traceparent`, the header that passes trace context along. To get `traceparent` sent and baggage held back, register a single component with OpenTelemetry and nothing that writes baggage. That component is the W3C trace context propagator.